An engineer at an online furniture retailer has a job that lists the members of each Claude group. She adds a step to read which settings are enforced for an organization, reuses the same key, and gets 403 Forbidden. The key was created with only `read:compliance_user_data`.

The problem is the scope, meaning the permission attached to a key. In the Compliance API, the effective organization settings endpoint (`GET /v1/compliance/organizations/{org_uuid}/settings`) needs a Compliance Access Key with `read:compliance_org_data`, and a key lacking that scope receives 403 Forbidden. The group members endpoint uses `read:compliance_user_data`, which explains why her earlier step succeeded.

She creates a Compliance Access Key (prefix `sk-ant-api01-...`) with both scopes and sends it in the `x-api-key` header. An Admin API key (`sk-ant-admin01-...`) is no substitute, since it also returns 403 Forbidden here.